Imagine a batch job on Claude Opus 4.7 that sets `max_tokens` to 200,000 under the `output-300k-2026-03-24` beta header. That fits the 300,000 cap that the header enables on Claude Opus 4.6, 4.7, 4.8, 5, and 5.5 and Claude Sonnet 5 and 5.5. Pointed at Claude Opus 5.6, the job errors, header or not. Either lower the value to at most 128,000, or keep the job on Claude Opus 4.7 if a single turn must be longer. The feature that Claude Opus 5.6 lacks is extended batch output.